The `metadata` parameter of Update Agent (`POST /v1/agents/{agent_id}`) in the Claude Managed Agents beta is a patch, not a full replacement. Setting a key to a string upserts it, meaning that the key is added or its value is updated. Setting a key to null deletes it. Omitting the field preserves the metadata. The stored metadata is limited to 16 keys of up to 64 characters each, with values of up to 512 characters.